**`file_upload` (Claude API beta browser toolset)**

`file_upload` is an action in the Claude API's beta browser toolset that sets the value of a file-input element to one or more files. Calls to it are typed `BetaBrowserFileUploadToolUseBlock`, and their input is `BetaBrowserFileUploadInput`. The `target` must be an element reference, and at least one of `paths` or `document_ids` is required.

```json
{
  "type": "tool_use",
  "id": "example_id_3",
  "input": {
    "target": { "type": "ref", "ref": "ref_7" },
    "paths": ["report.pdf"]
  },
  "name": "file_upload",
  "toolset_name": "browser"
}
```